`confirm` is a function that a developer passes when creating an instance of a computer toolset subclass. The computer toolset is the beta class for computer use in Anthropic's Python SDK (1.12.0 or later) and TypeScript SDK. Before every action, the SDK calls `confirm`. If it returns `True`, the action runs. Any other return value refuses the action, and Claude is told that a person turned it down.